**Editing `CLAUDE.md` and auto memory from Claude Desktop**

You can read and change a project folder's `CLAUDE.md`, along with the auto memory stored on your computer, from a local Claude Code session in the Code tab of Claude Desktop. Check two conditions first: the app is v18.19841.0 or later, and your plan is Pro, Max, Ultra, Team, or Enterprise. One route, for a saved local environment, is **Edit environment**. The other is the **Environment** card in the session details panel beside the chat: if that card lists them, click **Instructions** or **Memory**.